Anthropic's federation variables, such as `ANTHROPIC_FEDERATION_RULE_ID` and `ANTHROPIC_IDENTITY_TOKEN`, can stop the `ant` CLI with an error when only some of them are set. A configuration profile named by `--profile` or `ANTHROPIC_PROFILE` that doesn't exist has the same effect. Both are examples of leftover Anthropic credentials interfering with Claude Models on Google Cloud (Anthropic managed). When more than one credential is set, `ant` prints a note that identifies the one it uses.